Eager to finish, a quality lead offers Claude a login for an untested system while reviewing the choices for connecting it, and asks to be walked through the setup on the spot.

The connector options step of the `onboarding` skill in Claude for Manufacturing is written not to do that. It never attempts a connection or takes a credential. It never describes setup steps for a system outside the skill's four-row setup table, because that work belongs to the `custom-connector` skill once the plant chooses. It also never recommends a third-party server, and it never reports a system as connectable because a search result looked plausible. The quality lead keeps the login, reads what exists for the system, and turns to `custom-connector` if the plant decides on that route.